**I had imported a Claude Desktop export using Import as my own, and the early automatic copy skipped that data. Can I still get it?**

Some of it arrives with an update. Suppose the automatic copy in Claude Desktop on third-party (3P), which brings data from an earlier third-party configuration, ran on a version before 5.11492.0. If the copy is still turned on, version 5.11492.0 or later brings the projects and scheduled tasks of an export that you imported with **Import as my own**. The scheduled tasks come in turned off, so turn on those you want.

For sessions that remain missing, use step 2 of the import wizard, which imports sessions already on your computer. Your administrator must have turned the wizard on, and `allowedOrganizationUuids` must not be set.